Debugging a language-learning app's link to a flashcard service, a developer wants to see which step broke and what the remote server answered.

In Claude Managed Agents (beta, header `managed-agents-2026-04-01`), `POST /v1/vaults/{vault_id}/credentials/{credential_id}/mcp_oauth_validate` checks a stored `mcp_oauth` credential and returns a `vault_credential_validation` object:

```json
{
  "type": "vault_credential_validation",
  "credential_id": "vcrd_01ABC...",
  "vault_id": "vlt_01XYZ...",
  "validated_at": "2026-04-29T17:12:00Z",
  "has_refresh_token": false,
  "status": "invalid",
  "mcp_probe": {
    "method": "initialize",
    "http_response": {
      "status_code": 401,
      "content_type": "application/json",
      "body": "{\"error\":\"invalid_token\"}",
      "body_truncated": false
    }
  },
  "refresh": {
    "status": "no_refresh_token",
    "http_response": null
  }
}
```

`mcp_probe` holds the MCP handshake step that failed. Here the server answered `initialize` with a 401 and `invalid_token`. `refresh` holds the outcome of the attempted refresh, which in this case is `no_refresh_token`, consistent with `has_refresh_token` being false. The top-level `status` is `valid`, `invalid` or `unknown`, and `invalid` means the learner should be prompted to re-authorize.